**Hunting through Claude Console for a way to attach this org to our Claude Enterprise one, no luck. Wrong place?**

Yes, the link is made in claude.ai. The primary owner of the Claude Enterprise organization signs in, opens the Organization and access page under **Organization settings**, and uses the **Merge organizations** section to link the two under a shared parent.

That section isn't always visible. It appears only when your organization has both a parent organization and a verified domain; domain verification is the **Verify your domain(s)** step of single sign-on (SSO) setup. It is hidden if your organization is a hybrid deployment, or if your parent organization is enrolled in Centralized Management.